A data analyst is reconciling a messy spreadsheet. Some rows hold a record's ID, some hold only a name, and some hold an external ID. He needs to know whether each kind of row can be looked up. The Outreach plugin for Claude offers three lookup tools for each of four record types, namely prospects, accounts, opportunities and users. One tool gets a record by ID, one searches by name, and one searches by external ID. The prospect set shows the pattern:

```
prospect_get_by_id
prospect_search_by_name
prospect_search_by_ext_id
```

The same three methods repeat for the other types, in tools such as `account_get_by_id`, `opportunity_search_by_name` and `user_search_by_ext_id`. All three kinds of row in his spreadsheet therefore have a matching lookup, across twelve tools in total.